**Experimental MCP extensions: how they start**

An Experimental extension is a prototype, the first stage in the Model Context Protocol (MCP) lifecycle of SEP-3392 (created 2026-09-25). There are two ways to begin one, and either can happen before or after a SEP is drafted. An Extension Maintainer MAY add it under `specification/experimental/` in an existing `ext-<area>` repository, with Extension Maintainer approval only. Alternatively, any Maintainer MAY create an `experimental-ext-<name>` repository. Everything in that repository is Experimental, so it needs no stage directories.